# Code review: a Claude Code telemetry launch script

**Stated goal of the change:** export prompt text and custom command names from Claude Code through OpenTelemetry, and leave Claude's replies out of the export.

```bash
export CLAUDE_CODE_ENABLE_TELEMETRY=1
export OTEL_LOGS_EXPORTER=otlp
export OTEL_EXPORTER_OTLP_PROTOCOL=grpc
export OTEL_EXPORTER_OTLP_ENDPOINT=http://localhost:4317
export OTEL_LOG_USER_PROMPTS=1
claude
```

**Comment 1: approved.** `OTEL_LOG_USER_PROMPTS=1` is needed. Without it, the `prompt` attribute on `claude_code.user_prompt` events stays redacted.

**Comment 2: replies will be exported too.** The `response` attribute on `claude_code.assistant_response` normally reads `<REDACTED>`, and `OTEL_LOG_ASSISTANT_RESPONSES=1` is the switch that includes the text, truncated at the content limit (60 KB by default). This script leaves that variable unset, in which case `OTEL_LOG_USER_PROMPTS` decides, and it is on. Setting the variable to `0` keeps responses redacted. The `response_length` attribute reports the response text's length in characters.

**Comment 3: a side effect to expect.** On Claude Code v2.1.332 or later, a successful call to `SendUserMessage` or Cowork's `mcp__cowork__send_user_message` yields an `assistant_response` event with a `tool_use_id` and the message text in `response`. It is logged before `PostToolUse` hooks run, and its `tool_use_id` matches the call's tool result event. These events arrive only while response text is included, so redacting responses removes them.

**Comment 4: command names will collapse.** `command_name` passes built-in and bundled names such as `compact` or `debug` through unchanged, and an alias such as `reset` appears as typed. Custom, plugin, and MCP names become `custom` or `mcp` unless tool details are enabled.

**Requested additions, before the `claude` line:**

```bash
export OTEL_LOG_ASSISTANT_RESPONSES=0
export OTEL_LOG_TOOL_DETAILS=1
```